Contacts or companies that Lusha has returned in a Claude conversation can be moved out of the chat in two ways: into a Lusha Workspace table, or into the user's CRM, meaning Salesforce, HubSpot or another supported customer relationship management system. In the Lusha plugin from the Claude marketplace, both routes belong to one component, `save-or-export`.